Limits apply to an `org:admin` access token when it manages Workload Identity Federation itself through the Claude Platform Admin API. It may create or modify federation rules only if they are scoped to `workspace:developer` or `workspace:inference`. Rules scoped to `org:admin`, `workspace:manage_tunnels`, or `flagged_messages:read` are out of its reach. A federation issuer is off limits for updates as well whenever it backs a rule with any scope other than those two permitted ones.